**Q: Zoom Video SDK on Windows: `joinSession` returns success, `onSessionJoin` never fires. Why?**

Your program has no Windows message loop. The troubleshooting guide in the Zoom plugin for Claude (in Anthropic's `knowledge-work-plugins` repository) gives this as the cause of that exact symptom, and as the likely cause whenever SDK callbacks don't fire. Add a loop that pulls messages off the queue, translates and dispatches them, and then sleeps for a moment:

```cpp
while (!done) {
    MSG msg;
    while (PeekMessage(&msg, NULL, 0, 0, PM_REMOVE)) {
        TranslateMessage(&msg);
        DispatchMessage(&msg);
    }
    Sleep(10);
}
```

The inner loop drains the waiting messages, and `Sleep(10)` runs before the next pass.